**Before I send the delete for a bucket that's `draining`, what response should I expect, and is there a point of no return?**

Expect an error on the first try. For a `draining` customer-owned bucket under Enterprise Frontier Safeguards (EFS, in beta), the first Claude Admin API call to delete its External Storage, Anthropic's record of the bucket, returns a 400 error with `external_storage_in_use`.

Next, get the External Storage and look at `status.removal_started`:

- `false`: read the error's message, which tells you what to do.
- `true`: the removal can't be undone.

That `true` value is your point of no return. From there, you resend the delete every few minutes until it succeeds.